**Q: I've always assumed that when Claude Code retries a response without streaming, tool calls my hook deferred just fall through to the normal permission flow. Still true?**

That describes Claude Code before v2.1.349. On those older versions, calls that a `PreToolUse` hook answered with `permissionDecision: "defer"` went through the normal permission flow when the response was retried without streaming.

From v2.1.349 on, a non-streaming retry makes Claude Code refuse every call your hook deferred and tell Claude to make each one again. None of them stays pending. If your integration runs `claude -p` and relies on `"defer"` to pause Claude at a tool call while it gathers input, don't count on a pending call surviving from that retried response.